**Briefing: the HTML proposal report for TRES Finance rollup rules**

The `tres-rollup-rules` skill in the TRES Finance plugin for Claude Code proposes rollup rules, which aggregate repetitive sub-transactions into one entry per day or month. It presents its proposals in a standalone HTML report.

**Location.** The file is written to the working directory under a name such as `rollup-rules-proposal.html`, and the user is told the path so they can open it.

**Construction.** The skill uses `references/proposal-html-template.html` verbatim. The CSS and skeleton are copied as they are, and only the `<!-- PLACEHOLDER -->` comments are replaced with data rows. The CSS and layout are not regenerated, and the body is meant to stay under 4000 tokens.

**Volume column.** Its title is always `Volume (sub-tx / tx)`, and its values always carry a `~` prefix, for example `~1,240 / ~310`. The two numbers are the sub-transaction count and the distinct parent-transaction count validated by the review. The `~` sets the expectation that the ledger filters behind each candidate's "Preview matched txs" link cannot express every rule filter exactly.

**Colors.** High volume is a good result and never an alarm, so impact badges are green for HIGH, indigo for MEDIUM and grey for LOW. Red is kept for actual problems in the validation status and is never used for impact.

**Skipped table.** It includes the candidates that the review gate dropped.

**Rule names.** Each name is human-readable and unique within the proposal set, and it matches the name in the chat proposal table and in the create mutation's `name` field.